**Q: How is Claude supposed to produce an accurate number line or coordinate plane under the `k12-lesson-differentiation` skill?**

Anthropic's skill says a figure that has to be exact, with ticks on the lines, labels that don't collide and true size on paper, is drawn by a short Python script that Claude writes and runs, not by hand in HTML. If the sandbox has matplotlib, Claude uses it, and it writes both formats:

```python
fig.savefig("figure.svg")
fig.savefig("figure.png")
```

Otherwise the script writes plain SVG from the standard library. The figure is sized in inches, through `figsize` or at 96 px per inch in SVG, so that it prints at true size. Each figure is drawn once and reused wherever it appears.